Every morning a hotel group's housekeeping assistant checks room status for each property, one model turn per lookup. The developer wants a single script to do the whole sweep and report only the unready rooms.

Programmatic tool calling on the Claude API does this on supported models such as `claude-sonnet-5-6`. Two things go into the same `tools` list: the code execution tool, version `code_execution_20260120` or later, and the custom tool with an `allowed_callers` field, which names the contexts that can call it. In Python:

```python
tools = [
    {"type": "code_execution_20260120", "name": "code_execution"},
    {
        "name": "query_database",
        "description": "Execute a SQL query against the database",
        "input_schema": {
            "type": "object",
            "properties": {"sql": {"type": "string"}},
            "required": ["sql"],
        },
        "allowed_callers": ["code_execution_20260120"],
    },
]
```

Claude Haiku 4.5 accepts that tool version but doesn't support programmatic tool calling.